**Walk me through a session: a user turns orchestration mode on, chats for a long while, then turns it off. What does my code send?**

In Anthropic's Python example for the Claude API, three reminder strings cover that lifecycle. Each goes out as a mid-conversation system message, which requires a model and platform that support them.

- At switch-on, `MODE_ENTER`, the full text, is sent once.
- During the long chat, the one-line `MODE_REFRESH` is re-sent only after several user turns.
- At switch-off, `MODE_EXIT` is sent once.

```python
TURNS_BETWEEN_REFRESHERS = 10
MODE_REFRESH = "Orchestration mode is still on. Use the Workflow tool; see its standing consent section."
```

The constant sets the refresher interval. Workflow is the example's tool for running subtasks as parallel subagents.